The law-student plugin's cold-start-interview skill (Anthropic's claude-for-legal repository) has Claude report each integration with one of three marks, in this form:

```
- ✓ [Integration] — connected (tested)
- ⚪ [Integration] — configured but not verified. Open your MCP settings to confirm.
- ✗ [Integration] — not found. [Feature] will fall back to [manual alternative]. [How to connect.]
```

The ✓ mark follows a successful test call. The ⚪ mark is for a connector that cannot be probed from the current environment. The ✗ mark comes with the manual fallback and connection instructions.